Hannah is rotating through a general civil clinic. This week she has a parent seeking a change in custody, a client sued over a debt, and a routine filing to enter an appearance. She asks whether templates exist for such different matters.

The draft skill in the legal-clinic plugin, from Anthropic's claude-for-legal repository, lists a common template set that reaches all three areas:

- **Family:** protective order petition, custody declaration, motion to modify and financial affidavit.
- **Consumer:** debt validation letter, FDCPA demand letter, answer to collection complaint and motion to vacate default.
- **General litigation:** motion template, notice of appearance and certificate of service.

The skill tells Claude to match her request to the template set in the clinic's CLAUDE.md configuration file. Any draft is a starting point that Hannah revises and her professor reviews.